**Q: One relay hostname looks perfect in my `doctor` output and the other doesn't name our forward proxy. Half credit? This is a Claude Enterprise MCP tunnel.**

That result is a failed check. The tunnel client's `doctor` command, which shows how the client connects to Anthropic, reports on two `relay.anthropic.com` hostnames. Each of them needs both of these:

- a `path` line that names the forward proxy
- an `auth` line that starts with `OK`

If either line is missing for either hostname, stop, fix the cause and run the command again. On a running stack, keep the direct route to Anthropic open in the meantime. Don't be put off by `SKIP` at the start of the `path` lines, which is what a passing run shows.